# MCP servers and connectors in Claude Desktop v6.6395.0

MCP servers give Claude tools, and Claude Desktop can get them from more than one place. A person can add a local server under Settings > Developer. In a third-party deployment, an organization can supply servers through `managedMcpServers`. The release of 2026-11-17, v6.6395.0, affected both routes.

## Servers a person adds

Claude Code's managed settings include two lists, `allowedMcpServers` and `deniedMcpServers`. For local servers added under Settings > Developer, these lists had applied only in Code. The release extended them to Chat and Cowork. A server that the lists refuse stops after the update, and a notice tells the person so.

## Servers an organization manages

In third-party deployments, an `mcp_tool` hook can call a `managedMcpServers` server that is on the person's computer. SSH sessions began skipping such a hook. With the hook skipped, the action receives the usual permission check and nothing more.

An administrator who depends on the hook can keep it by setting the tool's exact name to `allow` in that server's `toolPolicy`. The setting reaches beyond SSH sessions, because Cowork and Chat then stop asking for that tool. The choice is between the hook in SSH sessions and the prompt in Cowork and Chat.

## Interactive connector apps

Some connectors have an interactive app. For third-party deployments, the release added a side panel in Cowork and Chat that holds such an app open beside the conversation.